Claude works best when asked for absolute pixel coordinates, so fractions of the image's width and height should be computed in your code. The divisor is the size of the image after the Claude API resized it, which can be derived from the uploaded dimensions and the model's tier limits: `1568` and `1568` on the standard tier, `2576` and `4784` on the high-resolution tier. In Python, `to_relative_coordinates` wraps that derivation and the division, yielding values in [0, 1].

```python
import math


def count_image_tokens(width: int, height: int) -> int:
    return math.ceil(width / 28) * math.ceil(height / 28)


def resized_size(
    width: int,
    height: int,
    max_edge: int = 1568,
    max_tokens: int = 1568,
) -> tuple[int, int]:
    def fits(w: int, h: int) -> bool:
        return (
            math.ceil(w / 28) * 28 <= max_edge
            and math.ceil(h / 28) * 28 <= max_edge
            and count_image_tokens(w, h) <= max_tokens
        )

    if fits(width, height):
        return (width, height)
    if height > width:
        resized_h, resized_w = resized_size(height, width, max_edge, max_tokens)
        return (resized_w, resized_h)

    aspect_ratio = width / height
    lo, hi = 1, width
    while lo + 1 < hi:
        mid = (lo + hi) // 2
        if fits(mid, max(round(mid / aspect_ratio), 1)):
            lo = mid
        else:
            hi = mid
    return (lo, max(round(lo / aspect_ratio), 1))


def to_relative_coordinates(
    x, y, original_width, original_height, max_edge=1568, max_tokens=1568
):
    # Pass the dimensions of the image you uploaded.
    resized_w, resized_h = resized_size(
        original_width, original_height, max_edge, max_tokens
    )
    return (x / resized_w, y / resized_h)
```